**Why a Cowork task can start with no plugins**

A member of a Claude Team or Enterprise organization might start a Cowork task on their computer and find every plugin missing, even one they added to Cowork on their own, along with the skills that normally sync from claude.ai. That is the expected result when the organization has turned plugins and skills off for everyone. An Owner makes that choice with the plugins and skills switch under Policy in Organization settings, and turning the switch on again reverses it.